A cell culture team lead wants to sort last month's counts by who ran them and when. In the nested files, the person and the time appear once per batch, above the individual samples.

The `flatten_asm` function, from the flattening guide of the instrument-data-to-allotrope skill (bio-research plugin, `anthropics/knowledge-work-plugins`), carries that information down when it converts hierarchical ASM JSON to a table. For each technique document `doc`, it runs:

```python
meas_agg = doc.get("measurement-aggregate-document", {})
common = {
    "analyst": meas_agg.get("analyst"),
    "measurement_datetime": meas_agg.get("measurement-time"),
    **device_info
}
for meas in meas_agg.get("measurement-document", []):
    row = {**common}
```

The field `analyst` keeps its name, while `measurement-time` becomes `measurement_datetime`. Both are merged with `device_info`, the instrument serial number and model, into `common`. Every row built from the `measurement-document` list starts as a copy of that dict. In the guide's example, Sample_A and Sample_B both show `jsmith` and `2024-01-15T10:30:00Z`.